**Q: My understanding is that a Claude Code background session locks in its effort when it's dispatched, so editing `effortLevel` afterward does nothing for it. Correct?**

That was the behavior before v2.1.203. In Claude Code v2.1.203, an effort inherited from the `effortLevel` setting began following later edits to that setting instead of being fixed at dispatch. Dispatch is the moment you start a background session, for example by typing a prompt in agent view.

The change applied to effort that the session inherited from `effortLevel`: if the session got its effort that way, later edits to the setting carry through. Agent view, opened with `claude agents`, is the screen for managing background sessions and is in research preview.